Before every infrastructure change, an engineer at a solar panel quoting service runs a homemade shell wrapper that prints the current AWS account and asks "Are you sure?". He wants the tooling itself to refuse the wrong account.

The Anthropic Terraform provider already does this on both of its AWS-based platforms: Claude Platform on AWS (`platform = "aws"`) and Claude Managed Agents on Amazon Bedrock (`platform = "bedrock"`). It signs each request with AWS credentials, which come from the default AWS credential provider chain or from the profile named in `aws_profile`. Unless those credentials belong to the account in `aws_account_id`, the provider stops.

```hcl
provider "anthropic" {
  platform       = "aws"
  aws_region     = "us-west-2"
  aws_account_id = "123456789012"
  workspace_id   = "wrkspc_01AbCdEf23GhIj"
  aws_profile    = "quoting-prod"
}
```

If `quoting-prod` resolves to any account other than `123456789012`, the run goes no further.